A build engineer at a game studio remembers a deployment bot that the team retired last spring. He wants to look up its description before setting up a replacement, but it doesn't appear when he lists the service accounts in his Claude organization.

The account is probably archived. List Service Accounts (`GET /v1/organizations/service_accounts`), part of the Claude API's beta organization API, leaves archived service accounts out by default. The optional boolean query parameter `include_archived` defaults to false, and setting it to true adds archived accounts to the results:

```bash
curl "https://api.anthropic.com/v1/organizations/service_accounts?include_archived=true" \
    -H 'anthropic-version: 2026-10-21' \
    -H "Authorization: Bearer $ORG_ADMIN_TOKEN"
```

The `$ORG_ADMIN_TOKEN` variable holds an OAuth access token with the `org:admin` scope, which he can get from `ant auth login --scope org:admin`. The endpoint does not accept Admin API keys.